**Breakout agents from the Agent SDK workshop**

A breakout agent, meaning the agent a participant works on during a breakout in Anthropic's Agent SDK workshop (anthropics/agent-sdk-workshop), can be the base of a real agent. Its tools use mock data, and swapping those mock tools for real integrations is the step that makes it real. In the Python Claude Agent SDK, the contract of the `@tool` decorator, which defines a tool, is the same for a mock and for a real API call, so the agent code does not change.